**Asking for one short text value**

Tomás maintains an MCP server that lists a contributor's open-source activity. His tool fails whenever nobody has supplied a GitHub username, and he wants the server to ask for it on the spot.

Form mode elicitation in the Model Context Protocol (specification 2026-07-28) fits, because it lets a server collect structured data through the client. Provided the client supports form mode, the server delivers this request inside `InputRequiredResult.inputRequests`:

```json
{
  "method": "elicitation/create",
  "params": {
    "mode": "form",
    "message": "Please provide your GitHub username",
    "requestedSchema": {
      "type": "object",
      "properties": {
        "name": {
          "type": "string"
        }
      },
      "required": ["name"]
    }
  }
}
```

When the user submits, the client retries the original request with this result in `inputResponses`:

```json
{
  "action": "accept",
  "content": {
    "name": "octocat"
  }
}
```

A username may be requested this way. Passwords, API keys, access tokens and payment credentials must not be; they require URL mode, which sends the user to an external page.